# How to test your cloud identity outside Claude Code

When a Claude Code credential error survives a refresh, check the identity with the cloud provider's own command-line tool. These steps assume the error's hint does not say credentials are managed by this environment; if it does, retry or contact your administrator instead.

## After `AWS credentials expired or invalid`

If the refresh command succeeded and the error still repeats, confirm that the identity is valid. Stay in the same shell and use the same profile:

```bash
aws sts get-caller-identity
```

## After `AWS authentication failed`

Begin with a refresh, in case an expired credential is the cause. Run the command named in the message when `awsAuthRefresh` (a configured refresh command) is set. Otherwise renew your SSO sign-in, access keys, API key, or proxy token yourself. With current credentials, check two things: that the required IAM permissions are attached to the identity you're using, and that the selected model is enabled for your account and region. The `aws sts get-caller-identity` command shows which identity your requests use.

## After `Google Cloud credentials expired or invalid`

For Google Cloud's Agent Platform, first renew the credential. With application default credentials, run the `gcpAuthRefresh` command that the message names, or sign in directly, then complete the sign-in and retry:

```bash
gcloud auth application-default login
```

With a service account key file, make sure `GOOGLE_APPLICATION_CREDENTIALS` points at a valid key. Should the error return after a refresh, confirm from the same shell that the identity works:

```bash
gcloud auth application-default print-access-token
```